Three values from a Console-created tunnel, namely the `tnl_...` ID, the tunnel token and the tunnel domain, must be in hand for one kind of Helm install of Claude Platform MCP tunnels (research preview). The same install calls for `openssl` 1.1.1 or a later release. Automatic tunnel creation by the chart's setup hook is a feature of programmatic access only, so here the tunnel has to exist in the Claude Console beforehand. This is manual provisioning, the route taken without programmatic access.